Seven steps take a user from their existing task list and memory to a closing report of task and memory changes. Loading the current state comes first, followed by syncing tasks from external sources and triaging stale items. The work then turns to memory: decoding tasks for gaps, filling the gaps, and capturing enrichment. The report ends the run. This sequence is what happens in default mode when someone runs `/productivity:update`, the `update` skill of Anthropic's productivity plugin in the anthropics/knowledge-work-plugins repository.